**A `fallback_credit_token` minted in the middle of a server-tool loop**

The `fallback_credit_token` in a refusal from Claude's beta Messages API refunds the cache-miss cost of retrying on the fallback model. When the token was minted mid-server-tool-loop and the partial content was continuable, it may only be redeemed one way: the same request body plus one appended `assistant` message carrying the partial text and paired server-tool blocks. If a same-body retry gets a 400 saying the token must be redeemed by continuing the partial response, retry with the appended message instead.